**Q: Agentic loops in Claude Code: what kinds are there?**

Anthropic's article "Loop engineering: Getting started with loops", dated June 30, 2026, names four kinds: turn-based, goal-based, time-based and proactive loops. The article describes how the Claude Code team defines agentic loops and presents the kinds as a progression. Turn-based loops are the starting point, and the progression moves from there to goal-based, time-based and proactive loops. It offers practical guidance on making that progression and on when to use each type of loop.